**Code review: limiting tool use in a GitHub monitoring agent**

This Python change uses `claude_agent_sdk` and follows the Claude Cookbook's Observability Agent notebook (September 12, 2025). `github_mcp` is the configuration dictionary for the GitHub server that speaks MCP (Model Context Protocol, an open-source standard for AI-tool integrations).

```python
from claude_agent_sdk import ClaudeAgentOptions, ClaudeSDKClient

messages = []
async with ClaudeSDKClient(
    options=ClaudeAgentOptions(
        model="claude-opus-5-5",
        mcp_servers=github_mcp,
        allowed_tools=["mcp__github"],
        permission_mode="acceptEdits",
        setting_sources=[],
    )
) as agent:
    await agent.query("What's the current CI status for facebook/react?")
    async for msg in agent.receive_response():
        messages.append(msg)
```

**Comment 1 (must fix).** `allowed_tools` only controls permission prompting, not availability. The agent still has Bash and could use the `gh` CLI instead of MCP. Add this option:

```python
disallowed_tools=["Bash", "Agent", "WebSearch", "WebFetch"],
```

**Comment 2.** Expect several calls for this question. The GitHub MCP server offers over 100 GitHub-specific tools, enough to monitor workflows, analyze CI/CD failures and give actionable insights for production systems. When the notebook sent this same question through its own `send_query` wrapper, the recorded run used `mcp__github__list_pull_requests`, `mcp__github__list_commits`, `mcp__github__pull_request_read` and `mcp__github__get_commit`.

**Comment 3 (suggestion).** If a later question should use fewer calls, state the limit in the prompt. The notebook's follow-up about flaky tests ended with "You can only make one tool call.", and the recorded run shows a single `mcp__github__search_issues` call. That sentence is a plain-language request about the number of calls, while `disallowed_tools` is the setting that restricts which tools are available.

**Comment 4 (background).** Reviewers unfamiliar with `ClaudeSDKClient` can read Notebook 00 (Research Agent) of the same series. It teaches `query()` and `ClaudeSDKClient`, basic tool usage with WebSearch and Read, simple agent loops and conversation management.